A backend developer deploys to a throwaway staging namespace many times a day, and Claude Code keeps stopping the deploy. His workaround is to approve it by hand each time.

The stops come from the classifier model in auto mode, and he can tell it what is routine. He adds the action to `autoMode.allow`, or describes his trusted infrastructure in `autoMode.environment`. Entries are plain English rather than patterns:

```json
{
  "autoMode": {
    "allow": [
      "$defaults",
      "Deploying to the staging namespace is fine, it's isolated from production and resets nightly"
    ]
  }
}
```

The block must go in `~/.claude/settings.json`, because the classifier ignores `autoMode` in project settings. Each list he sets keeps `"$defaults"`; otherwise his entries can replace the built-in rules. For the `environment` part, the `/auto-mode-setup` command can draft it from his project and recent sessions.